**`status: "failed"` from `issue_refund`**

`issue_refund` illustrates a guarded tool for async tools on the Claude Messages API. Its single input is the refund's ID. The application function behind it searches for that refund's approval and, finding none, answers with a `tool_result` block whose `status` is `"failed"`. A block can't have both `status` and `is_error`.

```python
# Application code (Python); approvals and pay_out belong to the application
def issue_refund(refund_id):
    if refund_id not in approvals:
        return "failed", "No approval on record for this refund."
    return pay_out(refund_id)
```

The application copies `"failed"` into the block's `status`.